**Which tool formats which files in the Ruby SDK**

The file extension decides which tool handles formatting in the Anthropic SDK for Ruby. For `*.rbi` files and `*.rbs` files alike, the formatter is syntax_tree. For `*.rb` files, a single tool covers linting as well as formatting, and that tool is rubocop. This split is described in the CONTRIBUTING.md of the GitHub repository anthropics/anthropic-sdk-ruby.